**`UserProfileListOrderBy` and `UserProfileListOrder` (Claude API)**

`UserProfileListOrderBy` is the sort field for listing user profiles in the Claude API, and `UserProfileListOrder` is the direction of the sort. User profiles are the end customers that a platform has registered.

```
UserProfileListOrderBy = "created_at" or "name"
UserProfileListOrder = "asc" or "desc"
```

The default sort field is `created_at`. Sorting by `name` is case-insensitive, and profiles without a name sort last.